**Q: The person who wrote our export code is out this week and someone needs to know how it behaves. Can Claude Tag answer, and how do I know it's right?**

Yes, provided an admin granted the GitHub repository to your Slack channel. Claude clones the repository, reads the code, and posts its answer in the thread, so the author isn't interrupted. To make the answer checkable, ask for the files behind it:

```text
@Claude in acme/data-pipeline, how does the export retry logic decide when to give up? Name the files involved.
```

The last sentence attaches proof. Anyone in the thread can open the named files and compare the explanation with the code itself.